A prospect who has already answered and then receives a scheduled follow-up can tell immediately that the outreach is automated. To prevent that, the sequence of follow-up messages halts as soon as any response comes in, and the business owner takes over the conversation. An out-of-office response counts too, holding the sequence until the out-of-office expires. Anthropic wrote this rule into the gotchas file of the outreach-composer skill in its Small Business plugin.